Multiple choice wasn't testing recall, and students were clicking through answers with no real engagement in the material. Experts at Syracuse University's School of Education gave that diagnosis to Jeff Rubin, by his own account, after he looked at the data and saw scores perhaps one point above average among those using his new study aid. The aid in question was the first practice exam he had created with Claude, a set of 20 multiple-choice questions.